**Sending a GitHub workflow's Claude Code traffic through a gateway**

To make a GitHub workflow that runs Claude Code use your organization's LLM gateway (its proxy to the model provider), give the action's step the gateway address and credential as environment variables. They go in that step's `env` block, and the `anthropic_api_key` input has to go because it would override the key. For an `x-api-key` gateway:

```yaml
steps:
  - uses: anthropics/claude-code-action@v1
    env:
      ANTHROPIC_BASE_URL: https://llm-gateway.example.com
      ANTHROPIC_API_KEY: ${{ secrets.GATEWAY_API_KEY }}
```

This works because Claude Code GitHub Actions takes three values from the environment: `ANTHROPIC_BASE_URL`, `ANTHROPIC_API_KEY`, and `ANTHROPIC_CUSTOM_HEADERS`.